Rewording has stopped helping at a home security company. Its developer routes customer tickets with the Claude API and `claude-haiku-5-5`, has applied standard prompt engineering and guardrail strategies, and still misses the accuracy target.

For complex scenarios, three further strategies can improve Claude ticket routing, and each answers a different symptom.

With 20 or more intent categories, consider a taxonomic hierarchy: a tree of classifiers in which a broad one hands each ticket to a narrower one. Multiple classifiers can increase latency.

When requests vary too much for one prompt to hold enough examples, store the examples in a vector database and use similarity search to retrieve the most relevant ones for each ticket.

When errors cluster around implicit requests, upset customers or tickets with several issues, account for those edge cases with explicit instructions or examples in the prompt.